**Matching a problem to the right log command**

Ask whether a failure in self-hosted Claude Managed Agents concerns the database schema change that precedes server startup or something later. The first kind belongs to the migration log and the second to the server log. Docker Compose users don't have to pick, since `docker compose logs migrate cma-server`, run from the Compose directory, shows both. Kubernetes users who want each server's most recent output run `kubectl -n cma-server logs -l anthropic.com/role=server --prefix --tail=20`, and those who need everything a server logged change the last option to `--tail=-1`.